Two teams working in different Workspaces cannot fetch each other's batch output through the API. Access belongs to API requests made in the Workspace where the batch was created, along with Console users who hold permission to view that Workspace's batches. Inside a single batch, requests likewise stay apart: each is handled on its own with no leakage between them. These are the isolation guarantees of the Message Batches API.